**How do I sort the Claude API cost breakdown? I'd like the cheapest workspaces first, going by list price rather than what we pay after discounts.**

Combine two query parameters on `GET /v1/organizations/analytics/cost`. `order_by` picks what to sort on: `amount` (the default, post-discount and pre-credit), `list_amount` (list price, pre-discount) or `time`. `order` picks the direction: `asc` or `desc`, with `desc` as the default. Choosing a metric ranks the rows by that metric in the `order` direction, so you want:

```
GET /v1/organizations/analytics/cost?starting_at=2026-09-01T00:00:00Z&group_by[]=workspace_id&order_by=list_amount&order=asc
anthropic-beta: analytics-usage-cost-2026-08-24
```

The beta header is required. Authenticate with an Admin API key or a key scoped to `read:analytics`; organizations with HIPAA readiness enabled receive a 400 error.